**Hi all! My side project tags incoming recipe submissions using an earlier Claude model, and I'd like to try Claude Haiku 5.5 instead. Is there a walkthrough for that switch, or do only the other models get one?**

Haiku is covered too. The Claude Platform documentation has a Claude Haiku 5.5 migration guide, devoted to that model alone and aimed at developers arriving from previous Claude versions. It sits beside the guides for Claude Opus 5.6, Claude Sonnet 5.6, and the combined one for Claude Fable 5.2 and Claude Mythos 5.2. Since you're still deciding whether to switch your recipe tagger, the Models overview is also useful, because it has performance comparisons. Look for version 5.5 when searching, as that is the Haiku version the guide targets.